**Headers for the Compliance API project document endpoint**

*Question:* Headers for `GET /v1/compliance/apps/projects/documents/{document_id}`? Is `x-api-key` mandatory?

*Answer:* Two headers are defined for this Claude Compliance API endpoint. The first is `anthropic-version`, a string; the example request sets it to `2026-10-21`. The second is `x-api-key`, also a string, and it is marked optional, so it is not mandatory. Anthropic's example curl call for this endpoint leaves `x-api-key` out entirely and sends the compliance key through an `Authorization: Bearer` header:

```bash
curl https://api.anthropic.com/v1/compliance/apps/projects/documents/$DOCUMENT_ID \
    -H 'anthropic-version: 2026-10-21' \
    -H "Authorization: Bearer $ANTHROPIC_COMPLIANCE_API_KEY"
```